"Claude for Legal teams" is an on-demand webinar from Anthropic about Claude Cowork in legal work. It shows how two kinds of organization, in-house legal teams and law firms, are using Cowork across contract review, drafting and day-to-day document work. The featured speakers are three Anthropic staff members: Maggie Russo from Applied AI, Mark Pike, who is Legal Counsel, and Grace Stewart from GTM.